Generating tokens or signatures for the Zoom Video SDK takes a secret, which appears under App Credentials for the Video SDK app in Zoom Marketplace. The secret is required and belongs on the server only, according to the Video SDK reference of the Zoom plugin in the anthropics/knowledge-work-plugins repository. The `.env` key given for it is `ZOOM_VIDEO_SDK_SECRET`.